**I have our server API key for self-hosted Claude Managed Agents. Where do I paste it to get into the browser console?**

Nowhere, because the console doesn't accept the server API key. You sign in through your identity provider instead.

Open the address that your applications call in a browser. If they call `https://cma.example.com`, go to `https://cma.example.com/`. Click **Continue with SSO**, and complete the sign-in with your identity provider. This depends on an administrator having set up single sign-on for the server. Once you're in, your role on the self-hosted Claude Managed Agents server determines what the console shows you.